While trimming code in a WPF fitness-coaching app, Luis finds one short call at the end of each image-building method and can't see what it does. He asks whether it is safe to delete.

The call is `Freeze()`, and the Zoom plugin's UI Integration Guide for Zoom Video SDK Windows includes it on purpose. It makes the image thread-safe, so a video frame can be passed across threads in WPF. The C# interop layer builds the frame, and the window displays it on the UI thread.

The guide calls it in both of its ways of producing a frame. After the PNG-stream conversion into a `BitmapImage`:

```csharp
bitmapImage.Freeze();  // Make thread-safe for WPF
```

After writing pixels directly to a `WriteableBitmap`:

```csharp
writeableBitmap.Unlock();
writeableBitmap.Freeze();  // Thread-safe
```

In each pattern it is the last step before the image is returned. Luis should keep it.